To find out whether a Microsoft Entra tenant was attached to or detached from an organization, query the activity feed of the Claude Compliance API with a type filter. Attaching a tenant is logged under the name `org_entra_tenant_linked`, while detaching one is logged under `org_entra_tenant_unlinked`. This request lists the detachments:

```http
GET /v1/compliance/activities?activity_types[]=org_entra_tenant_unlinked
```